A first-time plugin author, Oksana, has finished the body of a Claude Code slash command that asks setup questions and then saves a file. The block of settings at the top is still blank, and she is unsure how to declare which tools the command uses.

The example interactive commands in the plugin-dev plugin's command-development skill list AskUserQuestion, the tool that asks the user questions, in the `allowed-tools` field of the YAML frontmatter, next to whatever other tools the command needs. The basic setup example, which asks questions and creates a configuration file, uses:

```markdown
---
description: Interactive setup command
allowed-tools: AskUserQuestion, Write
---
```

The multi-stage workflow example lists more:

```markdown
---
description: Multi-stage interactive workflow
allowed-tools: AskUserQuestion, Read, Write, Bash
---
```

Oksana's command only asks and writes, so the first form matches it.